816 × 1056 is the fixed size of every printed US-Letter page on a lesson's Design canvas, with one artboard standing for one sheet of paper. The artboards run left to right in reading order and carry names built from the document and page number, such as `student_materials-p1` followed by `student_materials-p2`, while the title is the plain name. Tall or flowing pages are ruled out for student pages and for the observation template. These specifications come from `rendering/claude-artifact.md`, in Anthropic's `k12-lesson-plan-creation` skill within anthropics/k12-teacher-skills.